**Tool Reference: The Polywhaler Plugin for Claude**

Polywhaler tracks large trades on the prediction markets Polymarket and Kalshi. Its listing in the Claude marketplace names 24 tools, which are arranged below in three groups for study.

**Trades and wallets (10 tools)**
`get_trade`, `list_trades`, `list_wallet_trades`, `get_wallet`, `get_wallet_positions`, `get_wallet_score_history`, `get_wallet_clusters`, `list_clusters`, `list_aggregated_positions`, `add_to_watchlist`

**Smart Money and Bitcoin forecast (6 tools)**
Smart Money is Polywhaler's ranking of wallets by Smart Money Score, an algorithmic estimate from public trading activity that is neither a finding about any person nor financial advice. Its tools are `get_smart_money_flow`, `list_smart_money_leaderboard` and `list_smart_money_trades`. The Bitcoin price forecast is served by `get_btc_forecast`, `list_btc_forecast_history` and `list_btc_forecast_markets`.

**Markets and other tools (8 tools)**
`list_markets`, `list_crypto_markets`, `list_outcomes`, `list_insider_events`, `list_oracle_editions`, `get_black_swan_status`, `get_active_methodology`, `get_usage`

**What the tools are permitted to do**
All but one of the names begin with `get_` or `list_`, and the exception is `add_to_watchlist`. This matches the rule stated in the listing: apart from the watchlist, which is the set of wallets a user follows, every tool is read only. Placing orders, moving money and accessing a trading account are beyond all 24 tools.